A school administrator has heard that an AI can work through her folders and produce finished documents, and she would like to learn how. She has never written a script or opened a terminal, so she assumes that any training on the subject is aimed at programmers and has kept putting it off.

She is qualified for the Claude Academy course "Introduction to Claude Cowork," which teaches how to delegate multi-step work to Claude. No coding or command-line experience is needed. The course asks only for comfort with everyday desktop apps, which she uses all day. Its other prerequisites concern access: a paid Claude plan (Pro, Max, Team, or Enterprise), and the Claude desktop app for the lessons that work on folders on her computer. With those in place, the course takes her from first launch to confident daily use.